A shop owner asks Claude for a summary of last month's sales, and the e-commerce platform's tool responds with every order row it has ever stored. Lindiwe, the developer, built it that way because returning the whole table was simplest. Now she wants the server listed in Anthropic's directory as an MCP connector, meaning a server that exposes tools to Claude.

Response size is one of the functional quality criteria for connectors submitted to the directory. Responses must be reasonably sized for the task, and a tool shouldn't return a full database dump when a summary was requested.

Lindiwe reworks the tool so that a summary request returns a summary: totals and counts for the month in question, computed on her server. She reviews her other tools with the same question, checking whether what each returns is proportionate to what was asked.